# Code Review: A Temporary Upload Helper for the Claude Files API

A pull request adds a TypeScript helper that uploads a report for a one-day analysis job. It uses the Claude Files API, which stores a file so that Messages API requests can reference it by ID.

```typescript
import Anthropic, { toFile } from "@anthropic-ai/sdk";
import fs from "fs";

const client = new Anthropic();

// The file is guaranteed to be deleted after one day.
const temporary = await client.files.upload({
  file: await toFile(fs.createReadStream("report.pdf"), undefined, {
    type: "application/pdf",
  }),
  expires_in_seconds: 86400,
});
console.log(temporary.id, temporary.size_bytes, temporary.expires_at);
```

**Upload call: approved.** The stream is wrapped with `toFile` and typed as `application/pdf`, and `expires_in_seconds` sits next to `file` in the same object. The logged fields are right as well: `id` is the file ID, `size_bytes` is the size in bytes, and `expires_at` is the expiry time. The code sends no beta header, which is correct now that the API is out of beta, provided the project uses SDK 0.119.0 or later.

**Comment: change requested.** The line above the call overstates what expiry does. Files API expiry is not a guaranteed-deletion control. The comment should say that the file expires 86,400 seconds after upload.

**Reuse for permanent files: note.** If the expiry later becomes optional in this helper, callers need to handle `null`. With `client.files` and no beta header, that is the value of `expires_at` for a file with no expiry. Older code that sends `files-api-2025-04-14` behaves differently, getting the field back only when an expiry is set, so a check copied from such code needs a second look.